`scale` has no single default in the hillclimb/v2 `state.json` schema. The field is the upper bound of the raw score range of a `Metric`, the object defining a grading criterion, and the fallback follows the metric's `kind`. A `"binary"` metric defaults to 1, while `"float"` and `"judge"` metrics both default to 10. Every other bound, 5 or 100 for example, has to be written out.

```json
{ "id": "coverage", "kind": "float", "scale": 100 }
```